**Claude Tag settings that override Slack Connect access**

The **Enable Claude Tag** switch, the **Claude Tag version** setting and the **Blocked channel patterns** list can each keep Claude silent in a Slack Connect channel, which is a channel your Slack workspace shares with another company. This holds even after an admin has turned Claude on for Slack Connect. Claude doesn't answer when the switch covering the channel is off, when the scope's version is **Legacy (disabled)**, or when the channel's name matches a blocked pattern. The pattern rule has an exception in some Enterprise Grid setups. None of the three cases produces a notice.